# A pairing conversation before switching cleanup back on

Two operators run self-hosted Claude Managed Agents on Docker Compose. They turned off idle cleanup, which deletes a session's `/workspace` files after a set idle time, for a rollback some weeks ago.

**Mateo:** I'm ready to put the limit back. Shall I edit `.env`?

**Hana:** That comes third. First we confirm that we aren't on 0.17.x or earlier and that our idle limit has passed since any backup restore.

**Mateo:** We upgraded past 0.17.x last week, and we never restored.

**Hana:** Then the second job is to copy the session files that we want to keep.

**Mateo:** Why now? I assumed sessions would get a fresh idle period.

**Hana:** They don't. All the days with cleanup off counted as idle time. Any session already beyond the limit can lose its `/workspace` files within minutes of the change.

**Mateo:** The copies are done. What value goes into `CMA_SANDBOX_WORKSPACE_KEEP`?

**Hana:** Use the `.env` of the release that is running. If we noted a value before the rollback, it goes back in. What do the notes say?

**Mateo:** There was no such line. We added `CMA_SANDBOX_WORKSPACE_KEEP=0` ourselves.

**Hana:** Then delete the line. The default limit is 7 days.

**Mateo:** And to apply it, I run this in that release's Compose directory, in the terminal we set up for Compose?

```bash
docker compose up --build -d
```

**Hana:** Yes, but two sessions are still working. That command stops running sandboxes, so we wait until no session is running.